# Field notes: folders and repositories in Claude Code 2.1.352

A Claude Code session can involve more than one repository, and release 2.1.352 changed three things about how folders and repositories are handled.

**Viewing changes.** The `/diff` command gained tabs for the session's repositories, including a repository added with `/add-dir`. It also works now when the session was started in a folder that holds several repositories.

**Entering a worktree on a self-hosted runner.** Here the release became stricter, and the changelog labels the change as breaking. With workspace trust, `EnterWorktree` refuses two targets: a submodule, and a repository that the session didn't start with. There are two ways around the refusal. One is to use `cd`. The other is to add this option in the runner's wrapper:

```
--add-dir <path>
```

Anyone editing a runner's setup for this release has a second breaking change to handle, this time in log text. Alerts that match `may be severed` or `NOT reaching the child` need updating, because both phrases are gone. The text to look for is a `WARNING` line with `NOT delivered` or `never acked`.

**Locating the config folder.** A `~` at the start of `CLAUDE_CONFIG_DIR` isn't expanded. The result is a separate config folder for each project, and from 2.1.352 Claude Code warns about it at startup.